**`external_plugins/` in claude-for-legal**

`external_plugins/` is the directory of the `claude-for-legal` repository that holds plugins built and maintained by their vendor. Contributors should check with the vendor before changing any vendor-authored content there. Whitespace normalization and formatting changes are usually fine, because the vendor lands its changes via PR and does not mirror a fork. The repository's README.md contains the policy for these plugins.